Loredana Crisan, Chief Design Officer at Figma, gave this assessment of Anthropic's Claude Opus 4.6 model: "Claude Opus 4.6 generates complex, interactive apps and prototypes in Figma Make with an impressive creative range." Her statement appears in Anthropic's customer case study on Figma, the collaborative design and development platform. Figma Make is the Figma product that builds interactive prototypes or apps from a written description or an existing Figma design.